**Troubleshooting: the maintenance steps don't match my Claude Enterprise MCP tunnel install**

**"I see Helm and Docker Compose steps, but I deploy with Argo CD."** Use any step written for Argo CD. Where there is none, follow the Helm instructions. That fallback also covers `kubectl apply`, with or without Kustomize.

**"I use `kubectl apply`. Should I follow the Helm check for automatic certificate renewal?"** No. Every `kubectl apply` install uses the "your own server certificate" option, one of the tunnel's three certificate options, and that option skips the renewal check. You chose the expiry date of the server certificate and of its certificate authority (CA). Renew the certificate and replace the CA yourself before those dates.

**"I use Helm with my own server certificate."** The same exception holds. It follows from the certificate option, so the renewal check is skipped whichever tool deployed the install.

**"The commands refer to `mcp-tunnel`, and my install is called something else."** Helm commands assume the name `mcp-tunnel` and the file `values.yaml` unless a step states otherwise. For an install with another install name, put that name in place of `mcp-tunnel` in each step and command, including those in related procedures. For an install named `finance-tools`, `kubectl -n mcp-tunnel get secret mcp-tunnel` becomes `kubectl -n finance-tools get secret finance-tools`.

**"A Docker Compose command can't find its files."** Check your current directory. Docker Compose commands run in the install's deployment directory unless a step says otherwise, and a path such as `data/tls.crt` is relative to it.